The setup commands for granting verification access can be passed to someone else. If you're linking a cloud account in Anthropic's Verification Portal but aren't the admin of that account, send the commands to the person who is. For an AWS account, they show up when you click **Or use the AWS CLI**. The admin should run them exactly as shown.